"Payment details changed" is one of the signals in the triage rules of the inbox-manager skill, part of Anthropic's Small Business plugin. It covers new bank or remit-to information, an urgent wire request and a lookalike sender domain. Such an email goes into "Needs you," the bucket for items the business owner must personally act on. The rules add two conditions: a reply is never drafted for it, and it should be verified by phone.